"You can have multiple people and agents working together in the same workspace," CTO Nikhil Mathew said of his company's product. He also stated that whatever the agent produces can be streamed in real time and is 100% editable in the browser. These features reflect an emphasis on human-agent collaboration in the architecture of Mutiny, the startup whose Claude-powered agents create pitch decks and other sales assets.